**I'm ordering tickets for our Claude Opus 5.5 to Claude Fable 5.2 project. The model ID swap is ticket one. A colleague mentioned we're on "Legacy ZDR". Does that change the order?**

It does. Legacy ZDR is a legacy zero data retention arrangement, and sorting it out comes before anything else. Claude Fable 5.2 requires 30-day data retention and isn't available under Legacy ZDR unless Anthropic expressly authorizes it. Ticket one should be to enable 30-day retention for the workspace, or to confirm eligibility with your Anthropic account team. Skip that step, and every Claude API request to Claude Fable 5.2 returns a 400 `invalid_request_error`. Changing `claude-opus-5-5` to `claude-fable-5-2` comes afterward.